A platform engineer at a logistics company has rolled out Model Context Protocol (MCP) servers to several business units. She keeps patching the same holes by hand: tying logins to company identity, carrying user identity downstream, and keeping configuration consistent. She suspects other large organizations are building the same patches.

The MCP Enterprise Interest Group (Enterprise IG) is the community group for this. It is an Interest Group whose mission is to identify and document the requirements gaps that enterprises meet when they deploy MCP in production. The recurring areas are authentication integration, identity propagation, audit and compliance, gateway behavior, scalability and resilience, and configuration management, wherever these are not yet addressed at the protocol level. She can bring her recurring patches to the Enterprise IG as evidence of such gaps.